Telling whether two drop reports concern the same piece of reasoning takes a lookup in the outgoing request. Under the Claude API's preserved-thinking check in `drop_block` mode, each report is an `input_transformations` entry with a `path`. Resolve that path against the body actually sent, which leads to the block that was removed, and take a key from the block's own content. The key depends on block type: `data` for `redacted_thinking`, and `signature` for an ordinary `thinking` block.